The add-tasks skill belongs to the Task Manager for GoHighLevel plugin in the Claude marketplace. It creates one or several GoHighLevel tasks from plain words, meeting notes or a message. Each new task carries a customer, date, time and owner, and the tasks are added only after approval. The skill is intended for moments when someone says "remind me" or asks to "add a task or to-do".